Desktop control for Claude is reachable through several clouds as well as directly. Microsoft Foundry offers it, as does Claude Models on Google Cloud in both the Google managed and Anthropic managed forms. Amazon Bedrock (bedrock-runtime included), Claude Platform on AWS, and the Claude API complete the list. All of them mark the computer use tool as stable, though models limited to `computer_20251124` still need a beta header.